**I need to tag a few hundred claude.ai projects through the project tag endpoints. Where do I get all the IDs?**

Three places give you many IDs at once, and they are also where you find the ID of a classic project (one that isn't in the new projects experience):

1. **Export CSV** on the spend by project or tag page, under **Organization settings** in claude.ai.
2. The Claude Enterprise Analytics API, through Get Chat Project Usage for classic projects and `GET /v1/organizations/analytics/projects` for the new projects experience.
3. List projects in the Compliance API.

Coverage differs. The CSV holds projects with spend, the Analytics API returns projects with activity, and the Compliance API lists every project. The project tag endpoints themselves are in beta.